An interactive mystery game lets players chat for hours, so the Claude API condenses older turns into a summary. The developer hunts for a switch that would control reasoning for that summary alone, and keeps `max_tokens` tiny because in-game replies are short.

This condensing is compaction, requested with the `compaction` field (compaction on demand) or with a `compact_20260112` edit (compaction at a token threshold). The summary call doesn't get its own thinking setting. It uses whatever `thinking` the request carries, such as `{"type": "adaptive"}`, and it works within the request's `max_tokens`.

Two things follow for the game. The request's `thinking` is the only place where the summary's thinking is decided. And because `max_tokens` covers thinking and text together, a value sized for one-line replies should be enlarged on requests that may compact.